History moves, reloads, and page loads all arrive at the same method of a driver for Claude's beta browser toolset. The strings `"back"`, `"forward"`, and `"reload"` appear in the same field as real addresses. An address has passed your URL policy but is unmodified, so `iana.org` may come with no scheme; the example backend and example policy both prefix `https://`. That field is `input.url` of `navigate`, which also reads `input.tab_id` and returns a `BetaBrowserNavigateResult`. In TypeScript, with `backend` as your own wrapper:

```typescript
const page = await this.backend.goto(input.url, input.tab_id);
return { url: page.url, status: page.status, title: page.title };
```